A developer of a smart-greenhouse controller finds an odd log: an outcome for a watering request appears before the request does. The C# client then sees the request, assumes it is unanswered, and handles it anyway.

This ordering is possible in Claude Managed Agents (beta). The server's `BetaManagedAgentsUserCustomToolResultEvent` can arrive before the custom tool call itself. Record its `CustomToolUseID` in a set of closed calls, drop that ID from the approved calls still pending, and skip any call already closed.

```csharp
Dictionary<string, BetaManagedAgentsAgentCustomToolUseEvent> approved = [];
HashSet<string> closed = [];

// For each stream event e:
switch (e.Value)
{
    case BetaManagedAgentsAgentCustomToolUseEvent call when !closed.Contains(call.ID):
        // Check the call's permission and handle it here.
        break;
    case BetaManagedAgentsUserCustomToolResultEvent result:
        approved.Remove(result.CustomToolUseID);
        closed.Add(result.CustomToolUseID);
        break;
}
```

Removing the ID from `approved` stops a call that has a result from running later. The `when` guard covers the case where the result came first.